Checking the local user's own connection in a Zoom Meeting SDK for Windows app involves two choices. One is the direction, set by a boolean argument in which `true` means outgoing (sending) and `false` means incoming (receiving). The other is the media type, set by which meeting service method is called. Results cover the local user and nobody else in the meeting. As the Zoom plugin's Service Quality Monitoring example shows, video uses `GetVideoConnQuality`, audio uses `GetAudioConnQuality` and screen sharing uses `GetSharingConnQuality`.

```cpp
meetingService->GetVideoConnQuality(true);     // video being sent
meetingService->GetAudioConnQuality(false);    // audio being received
meetingService->GetSharingConnQuality(true);   // screen share being sent
```